Hundreds of patient messages a day, sorted in seconds, is the figure Anthropic gives for one healthcare use of Claude. In Anthropic's description, urgent matters are picked out, routine questions receive a drafted reply, and whatever remains is passed to the experts. On claude.com/solutions/healthcare this work appears under the title "Care coordination and patient messaging triage."